A backend developer at a logistics firm has been told that her team will run its AI coding tool through Google Cloud, and she wants to watch someone use it on actual programming work before she starts. She also cannot commit to a fixed meeting time. "Ship Code Faster with Claude Code on Vertex AI" fits both needs. It is a technical webinar on Anthropic's claude.com site, offered on demand. The session walks through the capabilities of Claude Code and how to set it up on Google Cloud's Vertex AI. Live demonstrations show Claude Code handling real coding tasks end to end. The featured speakers are Ivan Nardini, Developer Relations Engineer (AI/ML) at Google Cloud, and Roy Arsan, Applied AI, Anthropic. She can find it at https://claude.com/resources/webinars/ship-code-faster-with-claude-code-on-vertex-ai.